Twenty tools are named in a single financial data listing in the Claude marketplace. They include tools for prices, curves, volatility surfaces, fixed income, consensus data, macroeconomic data, company fundamentals and headlines. The list opens with `fx_spot_price` and closes with `yieldbook_scenario_calculation`. All 20 belong to the LSEG Connector, which gives access to data from LSEG (London Stock Exchange Group).